Seconds alone don't give the full picture in one kind of Claude API latency test. Some Claude models, when thinking is disabled, write their reasoning into the reply that users see. Tracking output tokens alongside timing is the way to catch this shift, and it belongs in every test of turning thinking off, a setting that only some models accept at some effort levels.